With the Legistry connector, Claude works on a German GmbH's or UG's documents in two ways. It can search, read and name receipts (Belege), contracts (Verträge) and official notices (Bescheide). It can also draft employment contracts, loan contracts, management contracts and shareholder resolutions (Gesellschafterbeschlüsse). The Claude marketplace listing groups these abilities under "Dokumente".